**Why one tool asks people to log in and another doesn't**

A help desk analyst supporting Claude for Excel on Microsoft Foundry gets the same question twice in a day: why does "Research" want a sign-in while "Internal tools" just works? He opens the configuration and finds no sign-in setting on either:

```json
[
  { "url": "https://mcp.example.com/mcp", "label": "Research" },
  { "url": "https://tools.example.com/mcp", "label": "Internal tools", "headers": { "X-Api-Key": "sk-tools-xxxxx" } }
]
```

This is `mcp_servers`, the list of remote MCP servers that the Claude Office add-ins use as connectors on third-party platforms. An optional field named `discover` controls whether users sign in to a server with OAuth, and its default depends on the entry. It is `false` when the entry has `headers` and `true` when it has none. "Research" has no headers, so it offers a sign-in. "Internal tools" has headers, so it doesn't. Writing `discover` explicitly replaces the default.